**I've used the Market Researcher plugin's axis suggestions for software names before. What does it offer when the companies are industrials?**

Under Industrial, the competitive-analysis skill's Frameworks Reference gives customization × scale as one common axis pair and geographic scope × vertical focus as the other. These differ from the Technology/SaaS entry you used, which crosses product breadth with customer segment and integration depth with geographic reach. Each pair names the two dimensions of a 2x2 matrix, the grid that splits into four quadrants. The list lives in `references/frameworks.md` within the competitive-analysis skill of the Market Researcher agent plugin, in Anthropic's anthropics/financial-services repository on GitHub.